A platform engineer runs an internal gateway that serves several models to Claude Code users. She has turned off nonessential network traffic on developer machines, yet wants the gateway's models listed in the picker with labels more helpful than a generic tag.

Gateway model discovery, enabled with `CLAUDE_CODE_ENABLE_GATEWAY_MODEL_DISCOVERY=1`, fills the `/model` picker with entries discovered from the gateway. Claude Code 2.1.257 (September 1, 2026) changed it in two ways that suit her.

First, discovery began running even when `CLAUDE_CODE_DISABLE_NONESSENTIAL_TRAFFIC` is set, since it only queries your gateway. She can keep both variables in place.

Second, discovered entries could show a `description` supplied by the gateway. Entries without one still read "From gateway", so she has the gateway provide a `description` for each model she wants labeled.